For conversation notes, the listed tools are `allo_create_conversation_note`, `allo_get_conversation_note` and `allo_delete_conversation_note`. For contact notes, they are `allo_create_contact_note` and `allo_delete_contact_note`. These five note tools belong to Allo, the plugin on the Claude marketplace that lets users handle SMS, call transcripts and recordings, and CRM contacts and deals from within Claude.